**`directoryRead: true` and baseline server duties (MCP Skills extension)**

`directoryRead: true` declares support for `resources/directory/read`, and a server that sets it MUST support every directory in the skill namespaces it serves. All servers implementing the MCP Skills extension MUST also serve valid Agent Skills and implement the methods they declare, including base Resources support. The declaration appears in `server/discover`, shown here for protocol revision `2026-07-28` or later:

```json
{
  "capabilities": {
    "resources": {},
    "extensions": {
      "io.modelcontextprotocol/skills": {
        "directoryRead": true
      }
    }
  }
}
```